Under the heading "Open regulatory matters," the cold-start interview of the ai-governance-legal plugin in Anthropic's claude-for-legal repository puts two questions to the user. One is "Any regulator who knows you by name?", which covers investigations, voluntary commitments and consent orders relating to AI. The other asks about pending procurement requirements, such as government contracts requiring AI certifications. Both are part of Part 2, in which the interview establishes the company's regulatory footprint.